**Measuring a test slice one request at a time**

To learn how much reasoning a harness loses by rewriting earlier turns on a Claude model with preserved thinking, such as Claude Fable 5.1, replay a test slice with enforcement turned on. Other traffic is unaffected, because opt-in happens per request through the field that takes `drop_block` (remove mismatched thinking) or `error` (fail the request). The same per-request rule makes the field risky in shipped code, where every call carrying it is enforced, so it belongs there only after the history edits are fixed.